**Error detection, references and .editorconfig formatting in Claude Code**

A C# developer working in Claude Code may want errors found and reported automatically, a way to jump to a definition or find references, formatting that supports `.editorconfig`, and suggestions informed by the context of the project. The Claude plugin marketplace on claude.com names exactly these as key features of one plugin: C# LSP, also known by its identifier `csharp-lsp`.